Claude Sonnet 3 was one of three models named in a deprecation announcement that Anthropic made on January 21, 2025. The other two were Claude 2 and Claude 2.1. All three belonged to a single Claude Platform announcement, so that date is the deprecation announcement date for each of the models.